Who runs the service explains why two AWS-related routes to Claude behave differently. Where AWS is the operator, acting as Anthropic's partner, features arrive on schedules that vary and the available set is smaller than the full API; that service is Amazon Bedrock. Where Anthropic itself operates the service over AWS infrastructure, the product is called Claude Platform on AWS.